Literal instruction following, design and frontend defaults, tool use triggering, response length, and the calibration of effort and thinking depth have model-specific advice for both Claude Sonnet 5 and Claude Opus 4.8. For Claude Sonnet 5 they are framed as changes from Claude Sonnet 4.6, in Anthropic's "Prompting Claude Sonnet 5". Of the two models' topic lists, subagent control appears only in the one for Claude Opus 4.8, whose guide is "Prompting Claude Opus 4.8".